**carta-brand-extraction**

`carta-brand-extraction`, a skill in the Carta Investors plugin on the Claude marketplace, captures a firm's brand: its colors, fonts, logo and imagery. It takes these from the firm's website, from a deck or PDF the firm already has, or from both. The result is shown as a brand board in HTML, PDF, PPTX or React, and the skill saves it to Carta.